**Help, I just saw `org_external_storage_draining` in our Compliance API feed. Is the data in our bucket being wiped?**

No, draining does not wipe the bucket. The data already in it is kept until it expires.

In `GET /v1/compliance/activities`, this activity means that External Storage, a bucket your organization owns and registered, began draining because the workspace update or archive that detached it left no workspace using it. Once that detach takes effect, no new data goes to the storage's bucket.

The `external_storage_id` field gives the tagged ID of the storage that is draining. Deletion of the External Storage by the organization is recorded under a different activity type, `org_external_storage_deleted`.